A reporting analyst groups Claude sessions by the person's email address. After some staff turnover, a pile of sessions collapses into one blank group, and per-person counts no longer add up.

The email is the wrong key. On a local session in the Claude Compliance API, `user` is the authenticated user at the time of the session. The object is always set, and `user.id` is always populated. `user.email_address`, however, is null when the user's account has been deleted, or when the user is no longer a member of an organization that the API key may read.

```json
{
  "user": {
    "id": "user_01GpKpLmNoPqRsTuVwXyZaBc",
    "email_address": "engineer@example.com"
  }
}
```

Grouping by `user.id` keeps each person's sessions distinct, and the email can serve as a display label when present. The list endpoint and `GET /v1/compliance/apps/sessions/local/{local_session_id}` resolve the email in the same way.